**Q: Our org has `allowManagedDomainsOnly` turned on, so I figure switching off filesystem isolation in the Claude Code sandbox is harmless. Right?**

No, the risk is still there with `allowManagedDomainsOnly` on. When `sandbox.filesystem.disabled` is `true`, a sandboxed command in Claude Code can write to any location your own account can write to. That covers your shell startup files, executables found on `$PATH`, and `~/.claude/settings.json`, the user settings file for Claude Code itself. By modifying files like these, a command can expand its own access. Enable `sandbox.filesystem.disabled` only for workloads you trust, whatever the value of `allowManagedDomainsOnly`.